Devraj, an analyst at a logistics firm on Claude's Team plan, wants to send an outside contractor a chat about warehouse routing. On his personal Pro account he has sent conversations to friends who opened them without signing in, and he expects the same at work.

What he used at home was a public link, which lets anyone holding it view a snapshot of a Claude chat. Public links are available on Free, Pro, Max, and Ultra plans. Members of Team and Enterprise plans can't create them. On those two plans, a shared chat is visible only to signed-in members of the same organization.

Devraj can therefore share the routing chat with colleagues in his firm's organization once they are signed in, but the contractor, who isn't a member, won't be able to see it.